**Q: I heard an MCP App has to be one self-contained file with everything inlined, so no external scripts at all. True?**

Not quite. In MCP Apps, the host fetches the UI resource from the Model Context Protocol (MCP) server, and that resource contains an HTML page. The page is often bundled with its JavaScript and CSS, but bundling is done for simplicity and isn't the only option. An app can also load external scripts and resources from the origins specified in `_meta.ui.csp`, the field that controls which external origins the app can load from. List the origin of an outside script there if your interface depends on it.